Finding out how long each browser operation takes in a Python agent means reading a clock on both sides of the real call. With the beta browser toolset in Anthropic's Python SDK, take `time.monotonic()` first, let the parent class do the work, then log the difference along with the member name and an ID guarded against an absent `tool_use`. All of it lives in `execute(self, context, name, input)` on a driver subclass. The override makes every member count as implemented, so switch off unserved ones with `configs`.

```python
def execute(self, context, name, input):
    t0 = time.monotonic()
    result = super().execute(context, name, input)
    call_id = context.tool_use.id if context.tool_use else "-"
    log.info("%s %s %.0fms", call_id, name, (time.monotonic() - t0) * 1000)
    return result
```